`org_user_invite_sent` is the Claude Compliance API activity type that records an organization user invite being sent. GET `/v1/compliance/activities` returns it as an `OrgUserInviteSent` object. Four fields are specific to the invite, and each is optional and may be null. `invited_email` holds the address the invite went to. `invited_role` holds the role the person will receive on joining. `invited_seat_tier` is a string. `invited_rbac_group_ids` is an array of strings with the IDs of the RBAC (role-based access control) groups that the person will be added to on joining.